**`statusDetails` options for Sentry issues**

`statusDetails` is a field in the body of a Sentry issue update. The `sentry-api` skill reference in Anthropic's claude-tag-plugins repository gives three options for resolving an issue:

```json
{"inRelease":"ver"}
{"inNextRelease":true}
{"inCommit":{"repository":"o/r","commit":"sha"}}
```

For ignoring an issue it gives five: `ignoreDuration` in minutes, `ignoreCount` as a number, `ignoreWindow` in minutes, `ignoreUserCount` as a number, and `ignoreUserWindow` in minutes.